Developers who want the same underlying Claude model to answer every request should send a model ID, because each ID is pinned to a single version for its whole lifetime. That stability does not extend to convenience aliases, the short names that the Claude API accepts for some earlier models. For Claude Haiku 4.5, the pinned choice is therefore the dated ID `claude-haiku-4-5-20251001`, not the alias `claude-haiku-4-5`.